Rafael has built a server that connects Claude to his firm's document store. Three different teams connect their own applications to it, and each has written its own opening messages for asking Claude to clean up a file. He would like to publish one agreed version from the server itself.

Model Context Protocol (MCP) has a feature for this, called prompts. A prompt defines a set of user and assistant messages that MCP clients can use. Rafael writes the messages once on his MCP server, defining them in Python with the `@mcp.prompt` decorator. Each team's application, acting as an MCP client, can request the prompt at any time and receive messages ready for the AI model.